The compiler rejects one line in a dog-grooming salon's booking assistant: `AnthropicClient client = AnthropicOkHttpClient.fromEnv();`. The developer imported the class on the left and expected the one on the right to come along with it.

The two names sit in different packages of the Anthropic Java SDK, so creating a Claude client takes two imports. `AnthropicClient`, in `com.anthropic.client`, is the type of the variable. `AnthropicOkHttpClient`, in `com.anthropic.client.okhttp`, is the class that produces the client through `fromEnv()` or `builder()`.

```java
import com.anthropic.client.AnthropicClient;
import com.anthropic.client.okhttp.AnthropicOkHttpClient;

AnthropicClient client = AnthropicOkHttpClient.fromEnv();
```

Both imports stay the same when the booking assistant uses the builder instead, as in `AnthropicOkHttpClient.builder().apiKey("your-api-key").build()`, the form meant only for cases where a specific key must be injected.